Whether an edit can be expressed by only appending to the conversation decides how a Claude API preserved-thinking migration report treats it. Where such a form exists, the report carries a numbered diff in "Changes". Keep-tail compaction without the `compact-2026-09-04` beta has no natural append-only form, so on Claude Fable 5.1 the outcome is a decision in place of a code fix: the measurement, the price of retaining the behavior and the selected setting (`"error"` or `"drop_block"`) are written up. Entries of that kind belong to "Causes measured and decided".